Rania leads a small team that writes software for BlueField DPUs and ConnectX networking devices. Her engineers already use Claude, and she wants to know whether a packaged add-on exists for their kind of hardware work, from writing the code to tracking down faults once it is running.

The Claude marketplace lists a plugin named NVIDIA DOCA, at claude.com/marketplace/plugins/nvidia-doca. Its listing describes it as "NVIDIA DOCA skills for developing, deploying, operating, and debugging applications on BlueField DPUs and ConnectX networking devices." That description matches the hardware her team targets and covers four stages of their work: development, deployment, operation and debugging. To get it, Rania opens the plugin's marketplace page and selects the "Add to Claude" link, which opens in a new tab.